**How to list a federation rule's workspaces with curl**

These steps call List Federation Rule Workspaces, a beta organization endpoint of the Claude API that returns the workspaces where a chosen federation rule is enabled.

1. **Get the right credential.** The endpoint needs an OAuth access token carrying the `org:admin` scope, and it does not accept Admin API keys. One way to obtain the token is to log in with that scope:

   ```bash
   ant auth login --scope org:admin
   ```

   The other way is to use a token obtained through a workload identity federation rule.

2. **Set the variables.** Put the rule's ID in `FEDERATION_RULE_ID` and the OAuth token in `ANTHROPIC_API_KEY`. The second name is only what the command below happens to use. The value sent after `Bearer` has to be the `org:admin` OAuth token.

3. **Send the GET request** to `/v1/organizations/federation_rules/{federation_rule_id}/workspaces`:

   ```bash
   curl https://api.anthropic.com/v1/organizations/federation_rules/$FEDERATION_RULE_ID/workspaces \
       -H 'anthropic-version: 2026-10-21' \
       -H "Authorization: Bearer $ANTHROPIC_API_KEY"
   ```

4. **Adjust the headers if needed.** Besides the authorization header, the endpoint takes two optional ones. `anthropic-version` is a string, set to `2026-10-21` in the command above. `anthropic-beta` is an array of AnthropicBeta values, and the command above leaves it out.

A successful call returns status 200 with the enabled workspaces in the `data` array.